The endpoint limits of Claude Managed Agents (beta) are one layer of control among several. They allow each organization 300 create requests and 1,200 read requests per minute, and they replace nothing else. An organization's spend limits still apply when its traffic is under both numbers, and its usage-tier rate limits still apply too. Compliance with the create and read figures grants no exemption from either of those organization-level limits.